Finding a claude.ai connector from inside Claude Code works only in cloud sessions, and two built-in tools split the job. One performs a keyword search for connectors, and the other uses what the search returned to suggest connectors to you. The keyword search is `SearchMcpRegistry`, and the suggestions come from `SuggestConnectors`. Outside a cloud session, Claude has access to neither of them.